An application that executes shell commands or file edits for Claude will sometimes hit a failure, for example a command that exceeds the application's timeout. The Claude API's bash and text editor tools handle this case the same way. The application still answers the `tool_use` request, copies that request's ID into `tool_use_id`, describes the problem in `content`, and flags the `tool_result` with `"is_error": true` so that Claude can recover.

```json
{"type": "tool_result", "tool_use_id": "...", "content": "Command timed out", "is_error": true}
```